The Bear case is one of three scenarios (Bear, Base, Bull) in the `dcf-model` skill, a discounted cash flow (DCF) model builder in Anthropic's financial-services repository. Its revenue growth is conservative, at the low end of the historical range. Margins compress or do not expand. The weighted average cost of capital (WACC) is higher, reflecting an increase in the risk premium. The terminal growth rate is lower, and capital expenditure (CapEx) assumptions are higher.